Browsing in Claude Cowork does not always require installing an extension, because the Claude Desktop app has a built-in browser that is being rolled out gradually. Cowork defaults to it unless the person is an existing user of the Claude in Chrome extension, in which case Chrome remains their preferred browser. Neither default is fixed: either option can be selected under Settings > Cowork > Preferred browser.